Two siblings compare notes over dinner. Amara has a translation agency with six people, and her brother Kofi works in HR at a logistics firm with a few thousand staff. Both companies use the same workforce platform, and Amara assumes that anything connecting it to an AI assistant is meant for firms the size of Kofi's.

Deel's listing in the Claude marketplace says otherwise: "Whether you're managing a team of 5 or 5,000, Deel brings your people data and workflows directly into Claude." Both of their teams fall within that range. Deel's listing describes the purpose as asking questions, getting instant answers and making decisions faster, securely.

Either sibling starts the same way, by choosing "Add to Claude" on the Deel plugin's listing, which connects Claude to their Deel account.